Claude Cowork is the Claude tool that is best for complex, multi-step tasks. Typical examples are research briefs, document creation, file organization and data analysis. It runs on desktop. Web and mobile access depends on the plan: Pro and Max plans have it, Team plans have it in beta, and Enterprise plans have it in beta where an admin has enabled it.